**Setting up an MCP server for agents from a self-hosted Claude Managed Agents deployment**

A self-hosted Claude Managed Agents deployment obtains access tokens by signing workload authorization grants and trading them at an OAuth authorization server. The MCP server's owner has a separate job from the authorization server's administrator, and both jobs must be done.

Start with discovery. Serve RFC 9728 metadata at the well-known address, and also at any `resource_metadata` address that your `401` responses give. Neither address may redirect. In the metadata, `resource` is the URL that agents call, and `authorization_servers` includes the authorization server's exact issuer URL. With placeholder addresses, those two fields look like this:

```json
{
  "resource": "https://mcp.example.com/mcp",
  "authorization_servers": ["https://auth.example.com"]
}
```

Next comes token validation. Verify or introspect the token before you act on a request, and check four things: issuer, expiry, scope, and audience.

Status codes depend on timing. A missing or invalid token gets `401`, and a missing scope gets `403`. Once a tool has started, though, report any failure as a tool error. If you answer with one of those statuses at that point, the deployment can send the request again and the tool runs twice.

Tokens must also stay out of tool results and tool descriptions.

Finish with two tests. Take a working token, swap two letters near its end, and send it. Then send a valid token issued for another audience. The MCP server must answer `401` to each.